**Briefing: Leeward Product Management Toolkit**

Leeward Product Management Toolkit is a plugin listed in the Claude marketplace on claude.com. It is built for product management, abbreviated PM, and it supplies three kinds of component: skills, commands and agents. The listing presents these as serving "the whole job" of product management. That description of scope is the listing's own claim about the plugin.

To support the claim, the listing names ten areas of work:

1. Market research
2. Competitive analysis
3. Strategy
4. Pricing
5. Launch planning
6. PRDs
7. Sprint planning
8. OKRs
9. Stakeholder updates
10. Adversarial review

Some of these terms are shorthand from the PM trade. A PRD is a product requirements document, which sets out what a product or feature should do. OKRs are objectives and key results, a format for stating goals along with the measures that show progress toward them. Sprint planning is the work of deciding what a team takes on in its next short development cycle. Adversarial review means examining a piece of work by deliberately looking for its weak points.

Read in order, the ten areas begin with understanding the market and competitors, pass through decisions on strategy, price and launch, and continue into requirements, sprints and goals. The last two entries concern reporting to stakeholders and challenging the work itself.